Skill content scanning, which Claude Enterprise organizations can enable for custom Skills in claude.ai and Claude Cowork, determines whether a Skill is usable. A failed scan blocks the Skill, and so does a scan that hasn't completed. A pass with a warning leaves the Skill usable behind a caution notice. Organization owners can allow some Skills that failed, as can members whose custom role can manage **Libraries**.